The account-only systems rules in Claude for Financial Advisors, a plugin from Anthropic, state that "A household grouping is a hint, not an answer." Some systems group accounts into households of their own. If an account sits in the same group as one the advisor has confirmed, Claude can put it on the list as a candidate, labeled with that grouping. Deciding which accounts belong to the household remains the advisor's job.